**If a session says `running`, it can't be waiting on me, right?**

My sweep job for Claude Managed Agents skips anything `running` and only inspects idle sessions. I figured a pending tool call always makes the session idle.

**Answer:** That assumption fails in two situations in Claude Managed Agents (beta): when workflow runs are open, and when the session uses async tools. In either one, a tool call can be waiting for your answer while the status remains `running`.

Two changes follow. First, answer each tool call as soon as its event arrives, without waiting for the session to turn idle. Second, if you use async tools, widen the scheduled sweep so that it examines `running` sessions for waiting calls in addition to the idle ones.